An administrator in a Claude Enterprise organization who wants an RBAC Group to stop having its own Claude Code managed settings can remove them through the Claude Code Managed Settings API. This is a beta API that is not offered to organizations outside Claude Enterprise. The removal is an HTTP `DELETE` request sent to `/v1/organizations/claude_code/managed_settings/rbac_groups/{rbac_group_id}`, with the group's ID in place of the final segment. The operation is named Delete RBAC Group Claude Code Managed Settings.